**Waiting for a "done" signal that never comes**

Wei builds a travel assistant that uses a ticketing company's Model Context Protocol (MCP) server. The server sends the traveler to a browser page to approve a purchase. Wei's client then waits to be told the approval is finished, and it waits forever.

Under the 2026-07-28 revision of the MCP specification, no such signal is sent. The Multi Round-Trip Requests pattern has the server return an interim `InputRequiredResult`, and the client retries the original request. For URL mode elicitation, an interaction that happens out of band such as this browser approval, the retry is how the client learns the outcome. Wei replaces his waiting loop with a retry of the booking request.

The ticketing server still has to match the retry to the right approval. The old `elicitationId` field was removed, so a server needing that correlation encodes its own identifier in `requestState`.